**Q: Where do the Skills endpoints live in the Claude platform API? I'm sketching out a client and want the overall layout before I read each call.**

The Skills API reference on the Claude platform (platform.claude.com) splits its endpoints into two groups. Calls that act on a skill as a whole sit under `/v1/skills`, and calls that act on a skill's versions sit under `/v1/skills/{skill_id}/versions`.

```
/v1/skills                        skill-level endpoints
/v1/skills/{skill_id}/versions    version-level endpoints
```

Each group has the same four operations: create, list, get and delete. The version path is nested inside the skill path, so every version call includes the `{skill_id}` of the skill that the version belongs to.